**Amazon Bedrock API keys bypass Claude Code's provider chain cache**

Of the five ways to set up credentials for Claude Code on Amazon Bedrock, one never goes through the AWS provider chain: the bearer token exported as `AWS_BEARER_TOKEN_BEDROCK`. The remaining four do, namely console sign-in credentials, SSO profiles, exported access keys and `aws configure` profiles. Only those four fall under the feature that keeps resolved results in memory, Claude Code's credential cache.